`client.beta.sessions.events.list` is the TypeScript SDK method, in the beta namespace, for polling the events of a Claude Managed Agents session. It takes the session ID as its argument. The awaited response has a `data` property that you iterate over, and every event in it has a `type` and an `id`.

```typescript
const events = await client.beta.sessions.events.list(session.id);
for (const event of events.data) {
  console.log(`${event.type}: ${event.id}`);
}
```